**Catching a tool failure before Claude sees it**

*Using the Claude SDK tool runner. When a tool blows up, I want to look at the result first and maybe bail out. Possible?*

Yes. The tool runner, the beta helper that executes your tools and feeds their results to Claude in a loop, has a hook for error interception. The helper is named `generate_tool_call_response()` or `generateToolResponse()`, depending on the SDK. It lets you inspect the tool result before that result returns to Claude. If you find an error, you can stop early or handle it yourself. Wanting to check for failures is therefore covered on the runner, and you don't need to rewrite the agent as a manual loop for it.